# Reply to a colleague building an audit pipeline

Hi Tomas,

You raised two problems with the Claude Compliance API: the **API** page is missing from your claude.ai Organization settings, and you want Activity Feed events from every organization in our Claude Enterprise tenant.

The missing page has two possible explanations. Either the role you signed in with cannot create Compliance Access Keys, or the Compliance API is not enabled for the organization yet. If you ever see the page but the compliance scopes are unavailable while creating a key, check the same two things. In claude.ai, the primary owner or an organization owner creates these keys.

That page would not solve your second problem, though. Its flow (go to claude.ai/admin-settings/api-access, click **Create key** under **Keys**, enter a name, select scopes, click **Create**) yields a key for a single organization, which can access that organization only. Our tenant has a parent organization with linked organizations beneath it. To cover all of them, the key must be a parent-organization key, created under Centralized Management at admin.claude.com. Decide this before anyone clicks anything, since the organizations a key covers are set when it is created.

On permissions, your pipeline reads only the Activity Feed, so ask for `read:compliance_activities` and nothing else. On a key that covers the parent, that single scope returns events for the parent organization and for every linked organization.

Regards,
Ines